**Our backends are a mix of Go, Java, PHP and Ruby. I planned one team rule: always put the cache flag on the tool result block. Does that hold for every Claude SDK we use?**

It holds for half of them. With the beta tool runner, the location of `cache_control`, the prompt caching marker, depends on the SDK.

Go and Java allow it only on the inner content blocks that your tool returns. Neither runner lets you set it on the outer `tool_result` block. Go uses the `CacheControl` field of `anthropic.BetaTextBlockParam`, and Java uses `cacheControl` on a text block inside `ofBlocks()`.

PHP and Ruby set it on the `tool_result` block itself. In PHP you build the result by hand and send it with `pushMessages()`. In Ruby you edit `runner.params[:messages].last` after `runner.next_message` returns and before the next request goes out.